**Q: Which setups actually belong in the grid when I sweep Claude models for latency on my eval?**

Cross three lists:

- every current-generation Claude model that your account can call, larger as well as smaller than the one you run today;
- every effort level that the given model accepts;
- the thinking settings that it accepts, among on, off, and up-front thinking off.

Each resulting combination is one configuration. Check the current documentation on models, the effort parameter and thinking to learn what each model accepts. Older models join the grid only if your project runs one now or you specifically want one tested. Hold every other lever at its baseline setting, the value it has in your current setup, during this sweep.